**`listAllChannelActivityLogs`, `listChannelActivityLogs` and `PerformOperationsOnChannels`**

`listAllChannelActivityLogs` and `listChannelActivityLogs` are two Zoom Team Chat API operations with the same summary, "List channel activity logs". The first is under the Chat Channels tag and the second under the Chat Channels (Account-level) tag. A third operation, `PerformOperationsOnChannels`, performs operations on channels. The Team Chat reference of the Zoom plugin in anthropics/knowledge-work-plugins lists their paths:

```
GET   /chat/activities/channels               listAllChannelActivityLogs
GET   /chat/channels/{channelId}/activities   listChannelActivityLogs
PATCH /chat/channels/events                   PerformOperationsOnChannels
```